**Migration guide: adding web search to a Python app that already handles client tools (Claude API)**

An application built around client tools reads each `tool_use` block, runs the tool and answers with a `tool_result`. That pattern covers user-defined tools and Anthropic-schema client tools such as the Bash tool. Web search is a server tool that Anthropic runs, and adding it changes three things.

**1. Do not execute or answer the new blocks.** Searches show up as `server_tool_use` blocks with `srvtoolu_` IDs. They need no `tool_result`. The outcome arrives as a `web_search_tool_result` block later in the same assistant turn, linked by `tool_use_id`. One exception affects timing: if a client tool was called in parallel, the response stops with `stop_reason: "tool_use"` and the search result is absent until the client results go back.

**2. Define the tool once and reuse the value.** A continuation has to send the same `tools`.

**3. Handle a new stop reason.** The API executes searches in a server-side agentic loop and might pause a long-running turn with `pause_turn`.

```python
client = anthropic.Anthropic()
tools = [{"type": "web_search_20250305", "name": "web_search", "max_uses": 10}]
question = {"role": "user", "content": "Research recent progress in solid-state batteries"}

response = client.messages.create(
    model="claude-opus-5-6", max_tokens=4096, messages=[question], tools=tools
)

if response.stop_reason == "pause_turn":
    response = client.messages.create(
        model="claude-opus-5-6",
        max_tokens=4096,
        messages=[question, {"role": "assistant", "content": response.content}],
        tools=tools,
    )
```

The second call keeps the model, `max_tokens` and `tools` of the first. Its `messages` list ends with the paused assistant content: there is no `tool_result` and no added user message. This code handles a single pause. A continued turn can pause again, so production code repeats the check up to a fixed limit and keeps every paused response in `messages`, in order.